**From a chat window to an application on the Claude Platform**

A conversation with Claude in a browser tab answers a question, and then the thread is over. Software that ships with Claude inside it works differently. It sends Claude structured requests, hands it tools, lets it act on real systems, and keeps that loop running whether the product has one user or a million. The Claude Platform exists to close the gap between these two situations, and building on it is a different skill from prompting. It requires knowing what a request contains, how an agent decides what to do, and where the costs and limits live.

The basic unit is the API request. With the Claude SDK, a developer calls `messages.create` to send a request to Claude, and the program reads back a structured response.

An agent is built on a cycle called the agent loop, in which Claude acts, observes and decides. The developer can write this loop by hand, or collapse the hand-written version with the SDK's Tool Runner. The Claude Academy course Claude Platform 101 teaches the manual version first, so that learners understand what the Tool Runner does for them before relying on it.

A few further concepts define what an agent on the Claude Platform is capable of:

- **Tool use** gives Claude reach.
- **Extended thinking** lets Claude reason through hard problems.
- **The context window** bounds what Claude can see.
- **Tools and permissions** together decide what Claude can do.

The last two items answer separate design questions. What information is available to Claude is a matter of the context window, while which actions are open to it is a matter of tools and permissions.